**Which role can create, archive or delete a memory store on Google Cloud?**

To create, archive or delete a memory store on Claude Models on Google Cloud (Anthropic managed), a caller needs write permissions that the predefined roles `roles/claude.user` and `roles/claude.admin` include. Creation with `POST /v1/memory_stores` checks `memoryStores.create`, archiving with `POST /v1/memory_stores/{memory_store_id}/archive` checks `memoryStores.archive`, and removal with `DELETE /v1/memory_stores/{memory_store_id}` checks `memoryStores.delete`. Those two roles also hold `memoryStores.update`. Someone who only reads can use `roles/claude.viewer`, which is limited to `memoryStores.get` and `memoryStores.list`, the latter authorizing `GET /v1/memory_stores`. That makes six memory store permissions in total.